**Q: I run our Claude organization but have no admin rights in Microsoft. The permission check for the Microsoft 365 connector found gaps. How do I get them approved, and will I lose the tool blocks I just set?**

After you pick your tools in **Fix tool permissions** (Team and Enterprise plans), select **Copy link** and send the message it copies to your Microsoft administrator. Someone who is a Microsoft administrator would select **Continue to Microsoft Entra** and accept the permissions there. Your blocks are safe, since both options save the limits you set on the tools. Once the administrator approves, Claude can take a few minutes to reflect it. Select **Test permissions** again to confirm that the approval went through.